**Slack thread to ticket with Claude Tag: possible?**

Yes, provided the channel has an issue-tracking connection such as Linear, Jira, or Asana. Post the request in the thread you want filed:

```text
@Claude file this thread as a ticket, assign it to the owner we discussed above, and post the link here.
```

That one message asks Claude Tag for three things: the ticket itself, its assignment to the owner named earlier in the discussion, and a link back in the thread. To confirm the tracker is connected, ask `@Claude what can you access from this channel?`. An admin can add the connection if the channel lacks it.